**We've set `is_error` on tool results for ages. Now that async tools add a `status` field, does it just sit alongside?**

It doesn't. In the Claude Messages API, one `tool_result` block can have `status` or `is_error`, but not the two together. With async tools, `status` is how you mark a slow call as `"running"` so that the real result can follow later, and a result can also have `status: "failed"`. Check your SDK helpers: if one of them fills in `is_error` for you, skip it for that result and write the block by hand. In Python, a failed result for a tool call `call` that raised `error` looks like this:

```python
{"type": "tool_result", "tool_use_id": call.id, "content": f"{type(error).__name__}: {error}", "status": "failed"}
```

Rust's `error_result()` is one such helper, because it sets `is_error`.